**I copied an example `subject_prefix` with `/ns/` and `/sa/` in it, but our services live on VMs with no namespaces. Does Anthropic require that shape?**

No particular shape is required. SPIFFE ID paths are defined by whoever operates the deployment, so the `subject_prefix` in your Claude API federation rule should mirror the scheme in your own SPIRE registration entries.

The example you copied follows `spiffe://<trust-domain>/ns/<namespace>/sa/<service-account>`, the default emitted by the `ClusterSPIFFEID` resource in spire-controller-manager. A common scheme for VM and bare-metal workloads is `spiffe://<trust-domain>/host/<hostname>/<service>`. Look at what your entries use, or decode a JWT-SVID and read its `sub` claim, and write the prefix from that.